Halfway through moving a purchasing bot to Claude, a consultant named Owen has two open questions. He sees two ways to call the agent and is unsure which to pick, and his client wants the agent's telemetry to land in the monitoring setup it already has.

Both topics appear in recipe 04 of the Claude Agent SDK cookbook, "Migrating from the OpenAI Agents SDK", in the anthropics/claude-cookbooks repository. The two calling styles differ in state: `ClaudeSDKClient` is stateful and `query()` is stateless. The recipe explains when to use each one.

On observability, the Claude Agent SDK has an OpenTelemetry export, and the recipe covers wiring that export into an existing stack. Owen finds both discussions in `04_migrating_from_openai_agents_sdk.ipynb` under `claude_agent_sdk`, where the running example is an expense-approval agent.